# Troubleshooting: adding a service account to a workspace fails

This entry covers the Claude API call `POST /v1/organizations/service_accounts/{service_account_id}/workspaces`, known as Add Workspace To Service Account, which assigns a service account a role in a workspace.

**You authenticated with an Admin API key.** This endpoint refuses Admin API keys. Switch to an OAuth access token that has the `org:admin` scope. There are two ways to get one: `ant auth login --scope org:admin`, or a workload identity federation rule.

**The response is HTTP 400.** Check whether the workspace named in `workspace_id` has been archived, because the endpoint answers 400 for archived workspaces.

**The workspace is active, but the request is still rejected.** Look at the other party. A service account that has been archived cannot be added to a workspace, and the API rejects the attempt.

**The response is HTTP 403.** Inspect `error.details.error_code` in the response body. The endpoint has one specific code, `sandbox_egress_restricted`, which comes with status 403. The general HTTP errors that apply to any method of the API can also be returned, so read the body before deciding on a cause.

**You cannot grant the billing role.** A service account is not allowed to hold `workspace_billing`. The string `"workspace_billing"` does appear among the possible values of `workspace_role` in the returned `ServiceAccountWorkspaceMember` object, because that field uses the `WorkspaceRole` type, but its presence in that list does not make it available to service accounts. Request `"workspace_admin"`, `"workspace_developer"`, `"workspace_restricted_developer"` or `"workspace_user"` instead.